**Is there anything in the Claude marketplace for working with Palo Alto firewalls? I'd love to stop clicking through screens all day.**

There is a plugin called PanOS MCP, listed in the Claude marketplace on claude.com. Its listing describes it as a way to "Control Palo Alto Networks PA-Series firewalls and Panorama with AI." That means it targets two things from Palo Alto Networks: the PA-Series firewalls and Panorama. The listing has an "Add to Claude" button and names individual tools such as `get_firewall_info`, `get_security_rules` and `add_static_route`. According to the listing, PanOS MCP offers 117 tools in total, grouped into 16 modules.